Some entries of a Claude API message batch may be errored, canceled or expired, sitting in the same stream as those that succeeded. A PHP results loop shouldn't assume that every entry is a success and go straight to `$entry->result->message`. With the Claude PHP SDK, the check that separates the cases is `$entry->result->type === 'succeeded'`; the remaining values are `'errored'`, `'canceled'` and `'expired'`.

```php
$notSucceeded = [];
foreach ($client->messages->batches->resultsStream($batch->id) as $entry) {
    if ($entry->result->type === 'succeeded') {
        echo $entry->result->message->stopReason, "\n";
    } else {
        $notSucceeded[$entry->customID] = $entry->result->type;
    }
}
```